**Finding a session by what you first asked it**

You may recall the opening prompt of a Claude Code background session but not its name, or the reverse. Agent view (research preview) can match on either one. Matches inside collapsed groups aren't hidden, because an active filter of any kind expands those groups, and the first hit is already selected for `Enter` to open. This arrived in Claude Code v2.1.287 along with the filter itself, written `n:<text>`:

```text
n:review
```